`/skills` lists the skills available in Claude Code. Typing filters the list by name, description, or source, and `t` sorts it by token count. `Space` or `Enter` cycles a skill's visibility to Claude and to the `/` menu, while `Esc` saves and closes. Three kinds of skill can't be cycled: plugin skills, skills with a `skillOverrides` entry in managed settings or the `--settings` flag, and skills whose frontmatter contains this line:

```yaml
disable-model-invocation: true
```